`rollout status` is the check that closes a settings change for self-hosted Claude Managed Agents on Kubernetes. After `helm upgrade`, restart the servers and then watch the result:

```bash
kubectl -n cma-server rollout restart deployment -l anthropic.com/role=server
kubectl -n cma-server rollout status deployment -l anthropic.com/role=server --timeout=5m
```

Fix any failure right away. When the new servers can't start, the old ones hold on to the old settings only until they restart.